**Q: A colleague told me the CMS Coverage connector has a tool for recent policy changes that looks back about a month unless told otherwise. Did I hear that correctly?**

You did. The tool is `cms_whats_new`, and it finds coverage determinations that were recently updated or newly published. By default it covers the last 30 days. It is one of the CMS Coverage MCP connector's tools in the Healthcare MCP Tool Reference, which is part of the Prior Authorization Review Skill in Anthropic's anthropics/healthcare repository. The same connector searches the two kinds of coverage determination separately: national ones with `cms_search_ncds` and local ones with `cms_search_lcds`.